**Elicitation's security rule: no secrets**

Elicitation, the MCP feature that lets a server ask the user for input through a runtime form, must not be used to request passwords, API keys or tokens. Anthropic's `build-mcp-server` skill states that this is a requirement of the MCP spec. The skill sends such secrets elsewhere: through OAuth, or through `user_config` with `sensitive: true` in MCPB bundles, which package a local stdio server with its runtime.